`compact_20260112` is the edit type that turns on compaction, a beta context-management feature of the Claude API. The Claude Cookbook's cost-optimization guide (August 9, 2026) enabled it with the Anthropic Python SDK through `client.beta.messages.create`, passing two betas and listing the edit under `context_management`. Here `SONNET` holds the Sonnet model ID. Compaction has a 50K trigger floor, so it does not fire in small contexts.

```python
r = client.beta.messages.create(
    model=SONNET,
    max_tokens=4096,
    messages=messages,
    betas=["context-management-2025-06-27", "compact-2026-01-12"],
    context_management={"edits": [{"type": "compact_20260112"}]},
)
```